Two people on a games studio's infrastructure team need to read the record of a trusted identity provider from the Claude API. Mei wants a one-time look from her laptop, and Dario is building a scheduled job. Both ask where the credential comes from.

The beta Get Federation Issuer endpoint (`GET /v1/organizations/federation_issuers/{federation_issuer_id}`) returns a federation issuer, meaning a registered external OIDC identity provider. It requires an OAuth access token with the `org:admin` scope, and such a token has two sources. The first is a login command:

```bash
ant auth login --scope org:admin
```

The second is a workload identity federation (WIF) rule. Mei chooses the login command, and Dario chooses a WIF rule for his job. Either route satisfies the endpoint as long as the token has the `org:admin` scope. Neither of them can substitute an Admin API key, which this endpoint does not accept.